An agent bids on used restaurant equipment at an auction site, and the owner approves each click on a bid button. The developer assumes that the page the owner judged is exactly the page that gets clicked, even though listings refresh on their own.

That assumption doesn't hold. In the beta browser toolset of Anthropic's Python and TypeScript SDKs, which connects Claude's browser use tool to a driver you supply, the `confirm` callable returns `True` (TypeScript: `true`) to let a call run. Such an approval covers the page as the last state report showed it, meaning the most recent report of the browser's state. The page can change before the call runs.

The owner's yes therefore applies to the reported page, including the URL shown from `tab_url` (TypeScript: `tabURL`). The developer shouldn't present it as a guarantee about what the live page contains when `left_click` executes.